**Whether the Common Room plugin needs its MCP server**

*Q: My understanding is that the Common Room plugin won't work until Common Room's own MCP server is connected and authenticated. Correct?*

Yes, that is correct. In the Common Room plugin, a partner-built plugin in the anthropics/knowledge-work-plugins GitHub repository, the Common Room MCP server is the primary data source for all skills and commands. Its address is `mcp.commonroom.io/mcp`, and it is listed in the plugin's `.mcp.json` file. The server has to be both connected and authenticated for the plugin to function. This differs from the plugin's calendar and conversation intelligence connectors, which are optional: skills that use them ask the user for details or notes when they are missing.